Strict tools, meaning tools defined for strict tool use, are capped per request as part of the schema complexity limits. Claude Opus 5.6 has higher limits than its predecessor. One request to Claude Opus 5.6 can include 256 strict tools, whereas a request to Claude Opus 5.5 can include 20.